# Self-test: predict what the client does

Each snippet runs on the Anthropic SDK release for Claude API version `2026-10-21`. One rule explains the answers: an API key and an authentication token now share the `Authorization` header, so a client holds one credential. Python v1, TypeScript v0, and C# v12 sent both, each in its own header.

**1. Python v2**

```python
client = Anthropic(api_key=key, auth_token=token)
```

*Answer:* It raises `ValueError`. The credential is one of `api_key`, `auth_token`, `credentials`, `config`, or `profile`. Two or more in the constructor, or in one `copy()` or `with_options()` call, fail, and `None` is not counted. Version 1 raised `TypeError`, and only for two of `credentials`, `config`, and `profile`. Platform clients have their own rules: `AnthropicAWS` accepts both arguments and sends the key.

**2. Python v2:** A client built from a profile gets a token through `with_options()`.

*Answer:* The token replaces the profile credential. A base URL and headers that came from the old profile are dropped in favor of the new credential's, while a base URL you passed yourself stays.

**3. TypeScript v1**

```typescript
const client = new Anthropic({ apiKey, credentials });
```

*Answer:* It throws a `TypeError`; v0 sent the key and ignored `credentials`. Pass at most one of `apiKey`, `authToken`, `credentials`, `config`, or `profile`, in the constructor or in one `withOptions()` call. `null` and `undefined` don't count.

**4. TypeScript v1:** Does `client.withOptions({ authToken })` need `apiKey: null`?

*Answer:* No. The token replaces the copied client's credential.

**5. C# v13**

```csharp
AnthropicClient client = new() { ApiKey = apiKey, AuthToken = token };
```

*Answer:* It throws an `ArgumentException`. The one credential is `ApiKey`, `AuthToken`, or `ClientOptions.Credentials`.